Looking under **Workspaces**, either on the AWS Console service page or in the Claude Console, reveals the ID of a workspace that was created from the AWS Console once account setup finished. Add an installed, configured AWS CLI and an active AWS account with a subscription to the service. Together with IAM permissions and outbound web identity federation (a one-time STS setting), these items are what Claude Platform on AWS requires before API calls.